**Q: We enabled HIPAA on our Claude Enterprise organization and Skills is switched off. Is something broken, and can we turn it on?**

Nothing is broken. Skills is off by default in Claude Enterprise organizations that have enabled HIPAA. An Owner can turn it on by going to **Organization settings > Plugins & skills**, opening the "Policy" tab, and enabling **Skills**. Before doing so, know that Skills is available to use but is not covered under Anthropic's Business Associate Agreement (BAA), and turning it on doesn't bring it under the agreement. Administrators who enable the feature are responsible for ensuring their workforce uses it in compliance with applicable legal obligations.